**`-base-url` and `-env` tell the admin CLI where to act**

`-base-url` gives `cma-server-admin` the address of your self-hosted Claude Managed Agents server, and `-env` gives it the ID of an environment.

```bash
echo "$ANTHROPIC_API_KEY" | ./cma-server-admin mint-key \
  -base-url http://127.0.0.1:8400 -env env_01595EKxaaTTGwwY3kyXdtbs -key-file -
```

The address `http://127.0.0.1:8400` depends on a port-forward to the server, so keep the port-forward running in another terminal. If the server is reachable for you at some other address, use that as the `-base-url` value and skip the port-forward.